After turning on automatic security checks for add-ons, a security analyst named Ruth is about to report that everything staff load into Claude has been examined. That would overstate the coverage.

In Claude Desktop on 3P (third-party mode), `skillScanningEnabled` (since version 3.1623.0) scans each skill or plugin a user creates or uploads before it can be used. The app does not scan:

- plugins from marketplaces
- anything saved before the key was turned on
- files changed any other way, such as by a Code session
- skills in `.claude/skills` folders
- files named as PDFs, Office files, databases, lock files, or most media types
- most programs and archives, and files such as `.docm`

Items in the last group bring a caution. Ruth lists these exclusions in her report and adds that detection quality depends on the organization's model.